**Reload MCP Configuration in Claude Desktop**

**Reload MCP Configuration** is a command in Claude Desktop's **Developer** menu. It applies changes made to `claude_desktop_config.json`, the file through which Claude Desktop can run a local Model Context Protocol (MCP) server, with no restart of the application. Select it after saving an edit to that file. The **Developer** menu appears once Developer Mode is on, which is done through **Help > Troubleshooting > Enable Developer Mode**.